Reviewing code with leaner inline prompts, in place of launching a large number of review subagents, became Claude Code's approach in release 2.1.274 under one condition: the model in use has no tuned settings of its own. Every model meeting that condition gets the inline prompts. The slash command that was changed this way is `/code-review`.